**Q: I'm new to this admin role. Someone wrote "the Claude add-in won't let me log in" with no other detail. What's my first move?**

Ask for a screenshot. When Claude for Microsoft 365 sign-in is managed from the Enterprise Admin Console, the message that the member sees, in the browser or in the add-in, identifies the problem. For example, "We couldn't verify your browser" means the browser check on claude.ai couldn't finish, while "Connection failed" means the add-in has your settings but can't connect to your provider. Fix the cause that the message points to. After that, ask the member to select "Try again" or to sign in again.